The xlsx skill, defined in `skills/xlsx/SKILL.md` in Anthropic's anthropics/skills GitHub repository, is a set of instructions for Claude to use when a spreadsheet file is the primary input or output. It covers opening, reading, editing or fixing `.xlsx`, `.xlsm`, `.xltx`, `.csv` and `.tsv` files, creating new spreadsheets, converting between tabular formats, and cleaning messy data with malformed rows, misplaced headers or junk. Its description excludes tasks whose main deliverable is a Word document, HTML report, standalone Python script, database pipeline or Google Sheets API integration, even when tabular data is involved.